Leftover accounts tend to linger at a tabletop-game crowdfunding site, and one labeled "test bot" is about to join them. It was made for checking a Keycloak realm that accepts workload authorization grants, which a self-hosted Claude Managed Agents deployment signs for its agents.

The test agent gets its user through the normal steps for adding an agent. The administrator adds a user with no group, assigns roles on the **Role mapping** tab, and links the provider on the **Identity provider links** tab, with the agent ID as **Username** and the grant's `sub` as **User ID**. The difference is that this user receives the role of every scope, while an ordinary agent gets only the roles of its own scopes.

As a result, whoever can start the test agent's sessions has every scope. The administrator deletes the user after any testing, and adds it again for the next round.